Limits on Claude API OpenTelemetry destinations (the OTLP endpoints that receive spans) cover how many exist, how many workspaces are selected and how long the URL is. An organization can have 10 destinations, and disabled ones count toward that number. Up to 1,000 workspaces can be selected for a single destination. An endpoint URL can be at most 2,048 characters long.